During a code review, a team lead asks how their Zoom integration decides whether a step is allowed when that step needs two permissions and the customer's token carries only one.

The team followed `executeWithDegradation(operations, accessToken)` from the authorization-patterns reference of the partner-built Zoom plugin for Claude (`anthropics/knowledge-work-plugins`), an example pattern for a developer's own backend. The function calls `getTokenInfo(accessToken)` and splits `tokenInfo.scope` on spaces to get the list of scopes, the permissions granted to the token. It then tests each operation in turn:

```javascript
const tokenInfo = await getTokenInfo(accessToken);
const tokenScopes = tokenInfo.scope.split(' ');

for (const op of operations) {
  const hasPermission = op.requiredScopes.every(
    scope => tokenScopes.includes(scope)
  );
  // ...
}
```

Because the test uses `every`, an operation counts as permitted only if the token holds all of its scopes. The step that needs two scopes and has one is therefore treated as not permitted.